**Is MCP's `structuredContent` the same thing as structured outputs, where the model is forced to follow a schema?**

They are unrelated, despite the similar names. LLM "structured outputs" refers to schema-constrained model generation, in which the language model's own output is held to a schema. In the Model Context Protocol (MCP) specification version 2026-07-28, `structuredContent` is a field of a tool result that holds data produced by the server. A weather tool, for example, might put its temperature, conditions and humidity readings there as JSON. The schema relevant to that field is the tool's optional `outputSchema`, which describes the structured results that the server returns from the tool.